The `inline_agents` switch carries a validation rule in the `multiagent_20261001` block of Claude Managed Agents (beta; not on Amazon Bedrock). Setting it to `{"type": "disabled"}` forbids self-defined agents, so the neighboring list must contain at least one agent. The API returns a 400 in two cases: `workflows.inline_agents` disabled while `workflows.predefined_agents` has no agent, and `subagents.inline_agents` disabled while `subagents.predefined_agents` (the roster for direct delegation) has no agent.